**Q: Allowed values for `source_system` in claude-for-manufacturing? And is `limble` still OK?**

The `source_system` column is a required string on every entity tab of the plugin's consolidated dataset, the working file produced by the `data-consolidate` skill. It names the system that a row came from. Version 6 of the dataset contract lists eight values:

```
netsuite
infor_m3
cmms
mes_export
historian_export
qms_export
planning_export
manual
```

The value `cmms` covers any CMMS connector. As for `limble`, it is accepted from earlier versions. The column works together with `source_ref`, which gives the file and row or the connector record ID, so that any number can be traced to its origin.